**Q: I resumed a Claude Code session, the model changed back to the one it had before, and my PreModelSwitch hook never ran. Bug?**

That's the intended behavior. PreModelSwitch, available in Claude Code v2.1.251 or later, runs only before switches that you or a client requested. Claude Code skips it for switches it makes on its own, and restoring the model when you resume a session is one of those. An automatic model fallback is another.

These self-initiated changes reach PostModelSwitch hooks only, the event that runs after the session's model changes. If you want to observe resumes and fallbacks, register a PostModelSwitch hook. A blocking PreModelSwitch hook won't stop them.